The `updated_at_gte` argument in Anthropic's Python SDK takes the largest `updated_at` timestamp read so far and lists the Claude Academy enrollments (members' course records) changed since then. It applies to the Admin API endpoint for Claude Enterprise organizations without HIPAA readiness enabled, called with a `read:academy` key.

```python
client = anthropic.Anthropic()
enrollments = client.organization.academy.enrollments.list(
    updated_at_gte="2026-10-08T18:04:10.250000Z",
    order_by="updated_at",
    order="asc",
    limit=1000,
)
```

Unchanged enrollments can appear too. Enrollments that left the list aren't reported, and one might be missed when its member rejoins or an email address or course title changes.